A construction company's contracts lawyer reads the agreement for an AI estimating service from start to finish and finds only ordinary service language, with no mention of AI anywhere. The vendor-ai-review skill in the ai-governance-legal plugin of Anthropic's claude-for-legal repository has a set response for this. It tells Claude to report: "There are no AI-specific terms in this agreement." Claude then explains that the vendor is providing an AI-powered service under general service terms, which means the customer has "no contractual protection on the highest-risk AI governance items (training, liability, model changes)." For any use case in the Elevated or High tier, the finding is rated 🔴. That is the skill's Critical rating, under which deployment should not proceed without resolution and the issue is escalated according to the team's playbook.